When a freelancer finishes a contract on a translation marketplace, the store of tool logins set up for that person has no further use. The marketplace's Ruby backend has an offboarding job, and the developer wants it to retire that store with a single line.

The store in question is a vault, the Claude Managed Agents object that holds credentials for MCP servers (the tool servers, such as Slack's or GitHub's, that an agent connects to). The Ruby SDK archives one through its beta namespace:

```ruby
client.beta.vaults.archive(vault.id)
```

The vault ID is the only argument, passed positionally. It is the `vlt_`-prefixed value, such as `"vlt_01ABC..."`, that `client.beta.vaults.create` returned when the vault was made, so the backend should save that ID with the freelancer's record at creation time.